Campers at an outdoor outfitter send its assistant two kinds of PDFs: trail guides they want condensed and gear rental sheets they want completed. The developer considers writing branching logic to choose which instructions `claude-sonnet-5` receives.

An Agent Skill, a folder whose `SKILL.md` points to further files, lets the request itself drive that choice. Asked "Extract the text from this PDF and summarize it," `claude-sonnet-5` with a custom `pdf-processing` Skill reads `pdf-processing/SKILL.md` and leaves `FORMS.md` unopened, since no form needs filling. Asked "Fill out this PDF based on what you know about me," with a `pdf` Skill equipped, it follows the reference to a second file:

```bash
cat /mnt/skills/pdf/SKILL.md
cat /mnt/skills/pdf/forms.md
```

Files left unread stay on the filesystem and cost zero tokens. On the Claude API, the Skill needs the code execution tool and an entry in `container.skills`.